An incident responder writing a new runbook reaches the step "establish what happened" and realizes she doesn't know what records the team's AI coding tool would leave behind. Anthropic's "The enterprise guide to securing coding agents" (November 23, 2026) includes this among its six questions for evaluating a coding agent: "Can you reconstruct an incident?" The guide gives two reasons to care, compliance and improving security over time. Its good answer has three parts: session telemetry export, an audit API (marked as Enterprise), and named known gaps, meaning that the vendor states where its coverage falls short. Its weak answer is "Logs are available on request." She can ask the vendor for each of the three items in turn and write the replies into the runbook.